SEP-1034 (created 2025-07-22), which added default values to all primitive types in Model Context Protocol (MCP) elicitation schemas, stated that the change raises no new security concerns. Elicitation is the way MCP tools request information from a user on demand. The proposal attached a reminder to that assessment: the existing guidance against requesting sensitive information still applies. It also pointed to client control over submitted data and to users being able to see and modify defaults. SEP-1034 is a Final historical record, and the current specification carries the authoritative requirements.